**System and developer message hoisting in the OpenAI SDK compatibility layer**

Hoisting is how the Claude API's OpenAI SDK compatibility layer treats system and developer messages sent from an official OpenAI SDK. The layer collects all of them, wherever they sit in the conversation, and concatenates them into the top-level `system` field. Their original positions are not kept. To add system instructions partway through a conversation, use mid-conversation system messages in the native Claude API.